# Rollout Note for Owners: Claude Cowork on Team and Enterprise Plans

Claude Cowork is included on Team and Enterprise plans, as it is on Pro, Max, and Ultra. Members can reach it through Claude Desktop (macOS, Windows, and Linux in beta), claude.ai, the iOS and Android apps, and the Claude in Chrome side panel. Several capabilities depend on an owner's action.

**First, identify the interface.** A message box with no separate **Chat** and **Cowork** options means the two are combined, and moving work between devices applies to every conversation. A box that shows both options is the legacy interface.

| Capability | Team | Enterprise |
| - | - | - |
| Web and mobile, legacy interface | In beta | Owner turns on **Cowork in the cloud** first |
| Computer use | Beta; owner turns it on | Beta; owner turns it on |

For the Chrome side panel, which members open with the Claude icon in the toolbar, an Enterprise owner needs to enable two things: Claude in Chrome and Cowork in the cloud.

**Computer use** means Claude clicking, typing, and navigating a member's screen directly. Some Team and Enterprise organizations don't have it. It needs Claude Desktop open and works on macOS and Windows, so members on Linux can't use it.

**Legacy limits to tell members about.** Two apply on both plans when **Chat** and **Cowork** are separate. Tasks started with the **Cowork** option can't use computer use, and Cowork sessions in a project tied to a local folder are supported on desktop only.